**The eye icon beside Token in the Claude Console**

The eye icon next to **Token**, on an MCP tunnel's detail page in the Claude Console, fetches the tunnel token. After the fetch, the copy icon copies the value. These two clicks are how the manual Docker Compose install of MCP tunnels on Claude Platform (research preview) obtains the token, which you then export as `TUNNEL_TOKEN` for the `cloudflared` container.